An operations director at a ticketing business wants customers helped at any hour, but she does not want to replace the help desk software and customer records her team already relies on. Decagon is a software platform for customer support that addresses this need. It uses Claude to create AI agents that deliver hyper-personalized customer service 24/7.

Decagon works by integrating with a company's existing ticketing systems and customer databases. According to Anthropic's Decagon case study, this integration allows enterprises across diverse industries to provide white-glove support, meaning attentive and individual service, at scale. The agents cover a range of work that runs from simple inquiries to complex processes that previously required human agents.